**How many times Claude tries again by itself in Slack**

Three is the most times a stopped conversation wakes up without help, and each retry comes with a longer stated wait than the one before. A user who writes a newer message in the thread in the meantime cancels the retry that was pending. These rules govern Claude Tag's automatic retry, and they hold only when Claude's message in the Slack thread says that it will retry automatically.